Amara is tidying a mobile app repository and wants every Claude Code file in one folder. She is about to drag three stray files from the top level into the hidden configuration directory.

Those three files belong where they are. Claude Code's project-scope files live in the repository under `.claude/`, with three exceptions that sit at the repository root: `CLAUDE.md` (project instructions), `.mcp.json` (the team's Model Context Protocol servers) and `.worktreeinclude` (gitignored files to copy into new worktrees). Amara's layout should look like this:

```text
CLAUDE.md
.mcp.json
.worktreeinclude
.claude/settings.json
.claude/rules/
.claude/skills/
```

Configuration that she wants outside this one repository is global scope. Global-scope files live in `~/.claude/` and apply across all her projects.